**Channels shared across different Claude organizations**

A Claude organization is the account a company sets up for Claude, and every Slack workspace where Claude Tag runs is connected to one. When a channel is shared across workspaces connected to different Claude organizations, Claude won't reply there and posts a refusal message instead. Slack doesn't show how a workspace is connected, so the refusal is the signal that this case applies. Move the request to a channel that belongs to one workspace, or send Claude a DM.